**Q: I'm new to this. If all I have is my company's website address, can Email Design & Copy - Automations.app really produce a whole email, plain-text version included?**

Yes, that is the job of the `design-email` skill in the Email Design & Copy - Automations.app plugin from the Claude marketplace. It takes a website URL, plus a brand kit if you have one, and turns them into a complete branded email. The listing names five parts of the result: the subject, the preheader (the preview text shown with the subject), the copy, downloadable responsive HTML and plain text. The brand kit is optional, so a URL alone is enough to begin. The skill is meant for uses such as new email templates, newsletters and announcements.